**Q: I pay for lead enrichment by the credit. My understanding is that Anthropic's small-business plugin asks me before it spends any. Correct?**

Correct: that is what the plugin's connector-neutrality rule requires. Lead-data connectors (the plugin lists Apollo and Clay in this category) charge credits per enriched row. A skill that uses one is told to name the row count and ask once per run before enriching, so the question comes a single time for the run rather than row by row. The file `shared/connector-neutrality.md` sums this up as "Metered connectors say the price before spending," and it describes the check as "an approval gate, not a ranking" of vendors.